A greenhouse-control dashboard uses Claude to write daily summaries for growers. Its developer searched for `top_p=` while upgrading the `anthropic` Python SDK from 0.x to 1.x, cleaned up those lines, and missed a settings dictionary that feeds the same calls.

The sampling parameters `temperature`, `top_p` and `top_k` were removed in 1.x, and they can appear in two forms. The search has to catch keyword arguments such as `top_p=` and quoted dict keys such as `"top_p"`. Searching for the bare name finds both:

```bash
rg -n -F "top_p"
```

```python
summary_settings = {"top_p": 0.9}   # counts if it feeds an SDK call
temperature = read_thermostat()     # unrelated, stays
```

The wider search also brings in noise. Only hits that feed Anthropic SDK calls count, so the thermostat's `temperature` variable is left alone.